**Is there a way to build a Landbot chatbot without leaving my coding agent? And is it an official thing or some third-party hack?**

Yes, there is a Landbot plugin listed in the Claude Marketplace. Its listing names Landbot as the maker, so it comes from the company itself, and the listing carries the "Anthropic verified" mark. As Landbot's listing describes it, the plugin lets you "build and publish AI agents and chatbots in Landbot from your coding agent." That covers two steps: creating the agent or chatbot, and publishing it in Landbot. Both AI agents and chatbots are named, and the coding agent is where you do the work.